**Update Bundle Repositories (Claude Tag)**

Update Bundle Repositories, in the Claude Tag beta organization API, replaces the GitHub repositories to which a Bundle grants Claude access. It works on two lists, one for write access and one for read-only access.

```
POST /v1/organizations/claude_tag/bundles/{bundle_id}/repositories
```

A list left out of the request is unchanged, and null or an empty list clears it. Moving a repository from one list to the other requires sending both lists. An entry that the list does not already hold must be available to the organization.